`input_schema` links a tool class to its input class in the Anthropic Ruby SDK. The tool inherits from `Anthropic::BaseTool` and implements `call(expr)`, reading typed fields such as `expr.operator`. An instance goes in `tools:` of `anthropic.beta.messages.tool_runner`, which sits under the `beta` namespace and handles the tool execution loop. `.each_message` iterates over the runner's messages.

```ruby
anthropic = Anthropic::Client.new

class CalculatorInput < Anthropic::BaseModel
  required :lhs, Float
  required :rhs, Float
  required :operator, Anthropic::InputSchema::EnumOf[:+, :*]
end

class Calculator < Anthropic::BaseTool
  input_schema CalculatorInput

  def call(expr)
    case expr.operator
    when :+ then expr.lhs + expr.rhs
    when :* then expr.lhs * expr.rhs
    end
  end
end

anthropic.beta.messages.tool_runner(
  model: Anthropic::Model::CLAUDE_OPUS_5_6,
  max_tokens: 1024,
  messages: [{role: "user", content: "What's 15 * 7?"}],
  tools: [Calculator.new]
).each_message { |message| puts message.content }
```